Dispatchers at a home-repair company wait on a Claude API assistant that turns a customer's description of a leak or a dead outlet into a work order. The product owner says she would pay something for quicker replies, but not an unknown amount.

Fast mode is a Claude API latency lever that may fit, and it costs money. Before timing or adopting it, establish two figures: what one work order costs today, and what fast mode would add, taken from its current documentation page along with its availability. If the owner hasn't set a cost limit, put both figures to her with the choices: no extra cost, up to double today's cost per task, or no limit. If a limit exists, state whether fast mode fits it, with the price. It counts as a win only after a measurement shows a shorter wait and the eval shows quality held.